**Giving sandboxed Claude Code commands extra abilities**

On macOS, a Bash command inside Claude Code's sandbox gains the ability to clone or create a Git repository in the working directory through `sandbox.allowNewRepositories`, and the ability to send Apple Events through `sandbox.allowAppleEvents`. For Linux and WSL2, creating user namespaces from a sandboxed command is permitted by `sandbox.allowNestedUserNamespaces`. Neither `.claude/settings.json` nor `.claude/settings.local.json` can set these keys. Place them in the user's settings or the organization's managed settings.